Refusal responses is the reference page in Claude Platform's refusals and fallback documentation that describes a refusal itself, meaning the response to a request that Claude declined. It covers three subjects: the fields that a refusal contains, when a refusal arrives, and how a refusal shows in batches, threads, compaction, and Managed Agents. It belongs to the same group of reference pages as Refusal categories, Fallback models, and Fallback with fast mode.